Having added token counters to a toy store's restocking agent, a developer has nothing to compare the first readings with. She wants a real pair of numbers from a small agent that reasons between lookups.

Anthropic's inventory agent on the Claude API supplies one. It uses adaptive thinking and a single `get_record` tool, and it sums `output_tokens` and `thinking_tokens` across all the requests in each turn. One run on Claude Opus 5.5 printed these lines:

```text
Turn: 595 output tokens, 99 for thinking
Turn: 733 output tokens, 148 for thinking
```

The first line belongs to "Will product MUG-7 sell out before a reorder lands?" and the second to the follow-up, "How about MUG-9? Can both share one order?" In each line the thinking figure is included in the output figure. These counts describe a single run on Claude Opus 5.5 with made-up records, so they serve as one reference point.